A roofing contractor worries about the kind of email that is easy to skim past: an insurance renewal, an agency letter, or a thread where he told someone a price was coming Wednesday. The inbox-manager skill in Anthropic's Small Business plugin has triage rules that send each of these to "Needs you," the bucket reserved for things the owner personally has to do. Hard deadlines include permits, insurance renewals, tax notices and bid due dates. Legal or regulatory items include contracts, lien notices, agency letters and subpoenas. A commitment already promised counts too: if the owner wrote "I'll get you a number Wednesday" and it is Wednesday, the item goes on his list. The plugin does not provide financial, tax, legal or HR advice.